Which key protects a plugin's release notes on Claude Enterprise? In an organization that has set up customer-managed encryption keys (CMEK), it is the organization's own key. Each version's files, its component list (skills and commands, for instance), its version number, and its display name and description receive the same treatment. This coverage applies to every plugin version in the Plugins API.